**Validate**, on the **Source** step of the developer portal for Anthropic's directory, runs the directory's validation checks on a plugin. If a finding blocks submission, the developer fixes it in the GitHub repository, pushes the fix, and validates again. Each result applies to one commit, so a push to the branch after validating means validating again before continuing.